**Q: For a chat built on the Claude API, I assumed I have to tag every message in the history with `cache_control`. Is that right?**

That isn't needed for the incremental pattern in the Claude Cookbook prompt caching tutorial (August 14, 2024), which ran on `claude-sonnet-4-5` with the Python SDK. Among the messages of each request, only the text block of the newest user turn gets the marker, called a cache breakpoint. Every other turn is sent unchanged, so the breakpoint advances as the conversation grows.

```python
messages = [
    {"role": "user", "content": [{"type": "text", "text": first_question}]},
    {"role": "assistant", "content": [{"type": "text", "text": first_reply}]},
    {"role": "user", "content": [{"type": "text", "text": new_question,
        "cache_control": {"type": "ephemeral"}}]},
]
```

On the next request, the marker moves to the next user message.